**Q: Can I forward the review memo from the claude-for-legal vendor skill to the vendor as is? It has the work-product header on it, so I figured it's protected.**

No. Anthropic's vendor-agreement-review skill in the claude-for-legal repository says the memo and the underlying agreement may be privileged, confidential, or both, and that the output inherits that status. It sets three handling rules. Distribute the memo only within the privilege circle, the group whose access doesn't waive protection. Mark it and store it where privileged materials live. Strip the work-product header before any external delivery, such as counterparty redlines or stakeholder summaries. The vendor sits outside that circle, so what goes to them is redline material without the header, not the memo.